**C# developer here. I set `Thread` myself, count tokens up front, and push bulk work through batches. Which of those get automatic resuming?**

None of the three. The Claude SDK's automatic resuming for Resumable Messages (beta) leaves out exactly those cases:

- token counting
- the Message Batches API
- requests where you set `thread` without using the thread helper (the field is `Thread` in C# and Go)

For threaded work, moving to the thread helper brings automatic resuming into play, since the helper and the tool runner both resume turns for you. If you keep setting `Thread` directly, send the continue request yourself with empty `messages` and the token. A paused batch request is resumed by sending its token back in a later batch.